A radio-equipment retailer abbreviated "antenna" when naming an agent's custom tool `ant__lookup`. Now an update that only switches on bulk parallel processing isn't accepted, and new sessions fail, although chats already under way still work.

In Claude Managed Agents (beta), a custom tool whose name starts with `ant__` blocks an agent twice. The agent accepts only an update that sends `tools` with no `ant__` name. A new session whose agent, after any overrides, has such a tool is refused with a 400. Existing sessions go on.

One `agents.update()` solves both problems. Send `tools` with the tool renamed (to `antenna_lookup`, for example) or removed, and turn on dynamic workflows, the many-agent runs that the agent starts for large jobs, in that same update through the `workflows` member of the `multiagent_20261001` block.